**Q: How many elements does the claim-chart skill use for negligence, and is causation one item or two?**

It uses five, with causation split in two. The claim-chart skill in Anthropic's claude-for-legal repository draws its negligence baseline from Restatement (Second) of Torts §§ 281, 328A and CACI 400. The elements are duty of care, breach of duty, actual cause (cause in fact), proximate cause (legal cause), and damages. Two jurisdiction caveats come with the template. Whether a contributory or a comparative negligence regime applies affects how the chart works as a defense. Also, some jurisdictions require physical injury before emotional distress damages can be recovered. The list is a baseline, and the jurisdiction's pattern jury instruction or governing statute controls.